Enrollment is the process that lets an Anthropic program, such as the Cyber Verification Program, be used by an end customer through your Claude-based platform. You create an enrollment link for the customer's user profile, which must already exist, and give it to them. The customer opens it and links the profile to their own Anthropic organization in the Verification Portal. The program is usable through your platform only if the customer's organization is approved for it. On some cloud platforms, you must link your cloud accounts as well.